# Decision guide: where to take a question about location in Claude

Three questions point to the right control or document.

**1. Which kind of product is it?**

- If it is a consumer product, such as Claude Free, Pro or Max, the Anthropic Privacy Center article "Does Claude use my location?" applies, and so does the rest of this guide.
- If it is Claude Code, check the account. The same article applies when the account is on one of those consumer plans.
- If it is a commercial product, such as Claude for Work or the Anthropic API, consult the separate documentation for commercial products.

**2. Which location use is the question about?**

- For product features like web search, Claude may determine a city/region-level location from the IP address. The user can control this, so continue to question 3.
- For platform security and anti-abuse, Anthropic infers a country/region-level location. There is nothing to configure: Anthropic describes this use as necessary to protect its users and business, and it cannot be toggled off. Anthropic's Privacy Policy is the place to learn more.

**3. Which surface is involved?**

- To stop location data from being used to enhance features like web search, go to the privacy dashboard.
- On non-web surfaces, such as the Claude mobile app and the browser extension, look to the device, because Claude's access to location data there is managed at the device level.